**Tasks that call for more than a list of output qualities**

Most prompts to Claude are well served by quality guidelines, a list of attributes for the finished answer. Some work benefits from extra direction: diagnosing a hard problem, reaching a decision, thinking critically, or any case where Claude should be pushed to take a "wider" view. For those tasks, the Claude with Amazon Bedrock course on Claude Academy suggests considering an ordered sequence for the model to follow, known as process steps.